**What controls Claude Code's wait for the first response headers**

Raising a streaming watchdog timeout in Claude Code can also move the first-byte deadline, which is the limit on waiting for response headers. This happens on connections where the deadline runs, other than a Claude apps gateway session, as long as the deadline has no value of its own: `CLAUDE_STREAM_IDLE_TIMEOUT_MS` and `CLAUDE_BYTE_STREAM_IDLE_TIMEOUT_MS` then affect it. The variable that gives the deadline its own value is `CLAUDE_STREAM_FIRST_BYTE_TIMEOUT_MS`. In a Claude apps gateway session it does one more job, since setting it switches the opt-in deadline on.

```bash
export CLAUDE_STREAM_FIRST_BYTE_TIMEOUT_MS=300000
```